Two test suites cover a brewery's inventory helper, which runs on the Claude API. On unit conversions, the current prompt gets 96%. On reorder forecasts, every prompt that the developer has tried gets about 0%. He assumes that the first job is solved and the second is impossible.

Both numbers are warnings about the evals themselves. The spread of existing results shows an eval's difficulty headroom, the room it has to separate better systems from worse ones. A baseline at roughly 95% or higher means the eval cannot discriminate at the top, so the conversion suite will not rank strong variants. Scores near 0% everywhere more often point to a bug in the cases or the grader than to an impossible task.

For the forecast suite, he can spot-check by running a case's reference answer through the grader to see whether it even passes.